**Q: Hi! I'm fairly new to Anthropic's C# library and I'm using the Google Cloud flavor of it. A teammate mentioned there's an endpoint for organizations, but our project is pinned to 0.2.0. Was it part of that release, or did it show up later?**

It showed up later. The organization endpoint was added to Anthropic.GoogleCloud, the Anthropic C# SDK's package for Google Cloud, in version 0.3.0, released on 2026-10-20. Your pinned version, 0.2.0, dates from 2026-10-14 and predates that addition. Moving to 0.3.0 brings a second change with it, because the same release also switched the Google Cloud integration to the v1 endpoints. If you consider going further to 1.0.0 (2026-10-21), note that it was marked as containing a breaking change.